# Creating the message thread helper in C#, Go, Java, PHP and Ruby

Message threads are a beta feature of the Claude Messages API that keeps a conversation on the server for a short time, so later requests carry only the new messages. The SDK thread helper manages a thread for you. It behaves the same in the C#, Go, Java, PHP and Ruby SDKs as it does in Python and TypeScript; only the spelling changes.

| SDK (minimum release) | Create the helper | Send a turn |
| --- | --- | --- |
| C# (`Anthropic` 13.2.0) | `client.Beta.Messages.Thread(new ThreadCreateParams { ..., Messages = [] })` | `await thread.Send(...)` |
| Go (v2.2.0) | `client.Beta.Messages.NewThread(anthropic.BetaMessageThreadCreateParams{...})` | `thread.Send(ctx, anthropic.BetaMessageThreadSendParams{...})` |
| Java (3.2.0) | `client.beta().messages().thread(ThreadCreateParams.builder()...build())` | `thread.send("...")` |
| PHP (1.2.0) | `$client->beta->messages->thread(...)` | `$thread->send([...])` |
| Ruby (2.2.0) | `client.beta.messages.thread(...)` | `thread.send_message({...})` |

Several details differ by language. In C#, `Thread` is an extension method that lives in `Anthropic.Helpers.Beta`, and `ThreadCreateParams` requires its `Messages` property, which is why the call passes an empty collection. Go names the constructor `NewThread` and takes a context as the first argument of `Send`. Java builds its parameters with `ThreadCreateParams.builder()` and can send a turn as a plain string. PHP passes the turn as an array. Ruby is the one language of the five whose method is `send_message` instead of `send` or `Send`.

Sending a turn is the core operation, but the helper offers more: streaming a turn, `append`, `update`, `fork`, `params`, a tool runner on the thread, and structured output.